**`aws configure sso --use-device-code` for SSH Code sessions**

```
aws configure sso --use-device-code
```

This command is what each user of Claude Desktop on 3P (third-party inference) runs on a Linux or macOS host to prepare it for Code sessions over SSH when the app uses in-app AWS sign-in. It sets up an AWS profile on the host and needs no browser there. The profile has to use the configured SSO account and the role named in `inferenceBedrockSsoRoleName`, since the SSH session signs in with the host's profile for that account and role.